**Auto mode for unattended Claude Code runs**

Auto mode is the mode to keep on when a Claude Code run goes unattended at work, and it is preferred over bypass permissions in that situation. In auto mode a classifier still reviews most of Claude's actions for danger, which gives the run a safety net while nobody is watching. That net has limits. The classifier covers most actions rather than all of them, it only flags dangerous ones, and it does not check whether the code Claude wrote is correct.